**Dictation data: audio recording and chat text (commercial products)**

Dictation on the Claude mobile apps lets a user speak a prompt, which is then converted to text. For Anthropic's commercial products, such as Claude for Work and the Anthropic API, Anthropic deletes the audio recording after converting the speech input to text. The text of the chat is not deleted along with the audio. It is retained in accordance with Anthropic's retention periods.